A form-mode elicitation result is what an MCP server returns in Model Context Protocol version 2026-07-28 when it wants the client to collect structured data from the user. It sets `resultType` to `"input_required"` and lists, under a key in `inputRequests`, an `elicitation/create` request whose `params` hold `mode`, `message` and `requestedSchema`. A `requestState` string can sit alongside `inputRequests`.

```json
{
  "resultType": "input_required",
  "inputRequests": {
    "bookingConfirmation": {
      "method": "elicitation/create",
      "params": {
        "mode": "form",
        "message": "Please confirm your Barcelona vacation booking: flights June 15-22, beachfront hotel, total $3,000.",
        "requestedSchema": {
          "type": "object",
          "properties": {
            "confirmBooking": {
              "type": "boolean",
              "description": "Confirm the booking (Flights + Hotel = $3,000)"
            }
          },
          "required": ["confirmBooking"]
        }
      }
    }
  },
  "requestState": "opaque-string-from-the-server"
}
```